**What does Momentic do with Claude, and at what scale?**

Momentic tests software before release. Its customers describe their tests in plain English, and Momentic runs through the interface to verify that everything works before a release ships. In the announcement of Claude's general availability in Microsoft Foundry, Momentic said it found Claude Opus especially suited to this work. On scale, the company said that "running it on Azure Foundry we now serve millions of tokens per minute with the reliability our customers depend on." Both the assessment of Claude Opus and the throughput figure are Momentic's own.